**Q: For a date range on the Claude skill analytics endpoint, every number is just the daily values added up, right?**

Only some of them. On `GET /v1/organizations/analytics/skills` (Claude API, Claude Enterprise plan), `starting_date` enables rollup mode, which aggregates a whole range into one row per entity. Addable counters are summed across days. A distinct count is never summed where summing could double-count, as would happen with someone active on several days. Its range value is one of four things instead:

- recomputed exactly over the window;
- approximate, with typical error under 2%;
- null;
- an exact per-day sum, for creation-event counts, whose per-day values cannot overlap.

Each field's own description says which treatment it gets, so check it before you compare a range value with daily values.